# Core Modules and Helpers in the Zoom Video SDK for Flutter

The Zoom plugin is a partner-built Claude plugin for planning, building and debugging Zoom integrations, kept in the GitHub repository anthropics/knowledge-work-plugins. Among its reference files is a module map for the Zoom Video SDK on Flutter, stored at `partner-built/zoom-plugin/skills/video-sdk/flutter/references/module-map.md`. The map is a short outline that sorts the SDK's parts into groups, and its first two groups are the core modules and the media and session helpers.

## The core

Two modules make up the core. The first, `native_zoom_videosdk`, covers the basic session operations: init, join and leave. The second, `native_zoom_videosdk_event_listener`, holds the EventType constants. These two are the only entries that the module map lists by identifier. Every other entry is described by its function.

## The helpers

Under the heading "Media and session helpers", the map gives five lines. Four of them cover media, communication, participants and capture:

- helpers for audio, video and share;
- a chat helper and a command channel;
- helpers for users and for sessions;
- helpers for recording, live stream and live transcription.

A fifth line gathers the remaining features. According to the map, the Flutter SDK also has helpers for subsessions, whiteboard, virtual background and phone/CRC.

## Reading the two groups together

The word "session" appears in both groups of the map. Joining and leaving a session are assigned to the core module `native_zoom_videosdk`, while the user/session helpers and the subsession helper are listed with the media and session helpers.